Where her map should appear in the chat, a logistics developer sees an empty rectangle. She checks the main console and finds no error at all.

That symptom is described in the build-mcp-app skill from Anthropic's mcp-server-dev plugin. An MCP app's widget, the interactive component rendered inline in chat, runs inside an iframe under a content security policy (CSP) that restricts what it can load. The skill calls CSP violations the #1 reason widgets silently fail, leaving a blank rectangle and no error in the main console.

Its debugging advice is to open the iframe's own devtools console and look there. One known cause is `import { App } from "https://esm.sh/..."`, since the CSP blocks the transitive dependency fetches and the widget renders blank. The skill's `references/iframe-sandbox.md` covers the CSP and sandbox constraints.